**A handed-off conversation that can't be found**

Noor, a computer science student, moved a Claude Code conversation about her coursework into the background, and the new background session stopped before it ran a turn of its own. Normally, opening such a session makes Claude Code resume the conversation it was backgrounded from. This time it refuses, because Claude Code can't find that conversation.

The refusal looks different depending on where she tries. `claude attach` prints `This session has no saved transcript`. Agent view, the research-preview session list opened with `claude agents`, shows a `restart this session fresh` hint below the list.

Pressing `Enter` on the same row again restarts the session with an empty conversation. Alternatively, she can run this from the shell with the session's ID:

```bash
claude respawn <id>
```